`claude rm` and deletion from agent view, the research-preview Claude Code screen for background sessions, both gained the ability in v2.1.214 to remove a completed session after the background service had gone idle. Agent view also became able to delete a session that was dispatched from a directory that isn't a git repository, such as a multi-repo workspace folder, and then entered a worktree. That required the worktree itself to belong to a git repository, because cleanup was resolved from the worktree instead of the dispatch directory. Both removals had been refused on every attempt before.